While reviewing a pull request for a ski-resort concierge app, an engineer notices that the Amazon Bedrock model ID has lost its geographic prefix. The old ID began with the prefix of one geography, and the new line reads:

```text
global.anthropic.claude-opus-5-6
```

The change affects routing. In this Claude Opus 5.6 ID for the `bedrock-runtime` endpoint, the `global` prefix lets AWS route requests worldwide. If the team wants requests to stay in one geography as they did before, the ID needs that geography's prefix.

Putting the old prefix in front of the new model name may not work, because Claude Opus 5.6 might not take it. The reviewer asks the author to check which prefixes Claude Opus 5.6 takes on Amazon Bedrock before the switch is merged, and then to choose between worldwide routing and an accepted geographic prefix.